**Q: Zoom Meeting SDK on Windows: which files can't I sign?**

Eight protected files cannot be re-signed or have new digital signatures added, according to the Windows deployment guide in the partner-built Zoom plugin of Anthropic's knowledge-work-plugins repository:

```
CptControl.exe
CptHost.exe
CptInstall.exe
CptService.exe
CptShare.dll
zzhost.dll
zzplugin.dll
aomhost64.exe
```

Five of them are executables and three are DLLs. The restriction covers both cases: re-signing one of these files and adding a new digital signature to it. Doing either causes Error 105035 and fatal errors, so skip all eight in your code signing process during build and deployment.